**How MCP judges that a feature is barely used**

When the case for deprecating a Model Context Protocol feature is that almost nobody uses it, the evidence is the word of SDK maintainers, for as long as no shared telemetry is available. The project lacked such telemetry at the time the rule was drafted, so maintainer attestation stands in for measured data. This ground for deprecation is called the "negligible adoption" criterion, and it belongs to SEP-2596 (Specification Feature Lifecycle and Deprecation Policy, created 2026-04-17), which left the telemetry question unanswered.